**Two places to write a permission policy**

A Claude Managed Agents agent is created once in Python with `client.beta.agents.create`, and later sessions refer to it by ID. Its standing instructions go in the `system` parameter. Its `tools` list can hold two kinds of entry side by side: the built-in toolset, `agent_toolset_20260401`, and custom tools that the developer describes.

```python
import anthropic

client = anthropic.Anthropic()

agent = client.beta.agents.create(
    name="Code Reviewer",
    model="claude-opus-5-6",
    system="You are a senior code reviewer.",
    tools=[
        {
            "type": "agent_toolset_20260401",
            "default_config": {"permission_policy": {"type": "auto"}},
            "configs": [
                {"name": "web_fetch", "enabled": False},
                {"name": "web_search", "enabled": False},
            ],
        },
        {
            "type": "custom",
            "name": "run_tests",
            "description": "Run the test suite",
            "input_schema": {
                "type": "object",
                "properties": {
                    "test_path": {"type": "string", "description": "Path to test file"}
                },
                "required": ["test_path"],
            },
            "permission_policy": {"type": "auto"},
        },
    ],
)
```

Compare the nesting. The toolset entry carries `permission_policy` one level down, inside `default_config`, while `configs` adjusts single tools by name. The `run_tests` entry carries `permission_policy` at its top level, next to `name`, `description` and `input_schema`. Under the `auto` policy a call can pause for approval; an unattended run should answer `deny`, and no run should answer `allow` to every paused call.

Both web tools are off here because reviewing code does not call for them. A job that reads live data, such as current prices, needs `web_search` and `web_fetch` enabled, and that switch is only half of the setup. If the session's environment uses `limited` networking, the two tools reach only hosts named in `allowed_hosts`, and an environment that names none gets no page and no search result back.